`ThinkingBlock` entries hold the model's thinking in a Claude response read with the Anthropic C# SDK, and when present they precede the `TextBlock` in `response.Content`. A plain loop therefore prints thinking first and the answer afterwards. `TryPickThinking` and `TryPickText` narrow each union-typed block to its concrete type:

```csharp
foreach (var block in response.Content)
{
    if (block.TryPickThinking(out ThinkingBlock? t))
    {
        Console.WriteLine($"[thinking] {t.Thinking}");
    }
    else if (block.TryPickText(out TextBlock? text))
    {
        Console.WriteLine(text.Text);
    }
}
```